**Timeline of a Zoom bot's session, from joining to leaving**

The partner-built Zoom plugin for Claude (anthropics/knowledge-work-plugins repository) includes a meeting-bots guide whose Meeting SDK code patterns can be arranged along the life of one session.

**After joining.** The bot starts receiving audio with `GetAudioRawdataHelper()->subscribe(new AudioRawDataDelegate())`, where `AudioRawDataDelegate` is its subclass of `IZoomSDKAudioRawDataDelegate`.

**As people come and go.** A class implementing `IMeetingParticipantsCtrlEvent` receives `onUserJoin`, `onUserLeft` and `onHostChangeNotification`. Inside `onUserJoin`, the guide loops over the list of user IDs, looks each one up with `GetUserByUserID(userId)`, and subscribes to that person's video if needed.

**When a user's video is wanted.** The bot gets `GetRawdataRendererHelper()`, calls `setRawDataResolution(ZoomSDKResolution_720P)` on it, and then calls `subscribe(userId, RAW_DATA_TYPE_VIDEO, new VideoRawDataDelegate())`, where the last argument is the bot's frame-handling delegate.

**At a planned exit.** The steps run in a fixed order: stop raw data subscriptions, stop recording if it is active, leave, and wait for the ended status.

```cpp
void Bot::leaveMeeting() {
    GetAudioRawdataHelper()->unSubscribe();

    auto recCtl = m_meetingService->GetMeetingRecordingController();
    recCtl->StopRawRecording();

    m_meetingService->Leave(LEAVE_MEETING);

    // Wait for onMeetingStatusChanged(MEETING_STATUS_ENDED)
}
```

**On an unexpected disconnection.** The status callback `onMeetingStatusChanged` checks whether the status is `MEETING_STATUS_ENDED` or `MEETING_STATUS_FAILED`. In either case it runs cleanup, and it can then schedule a reconnect, which the guide treats as optional.